**The `DESIRED_COUNT` variable for `setup.sh`**

`DESIRED_COUNT` is a variable that `setup.sh` uses for the task count of the Claude apps gateway service on ECS Fargate. The script is part of the `examples/gateway/aws` example bundle in the `anthropics/claude-code` repository. Before you re-run it on a service that is already deployed, set `DESIRED_COUNT` to that service's task count. Otherwise the count resets to 1. A service running three tasks, for example, needs the variable set to 3.